**Q: Email or e-mail? And "data is" or "data are"? What does Anthropic's brand-review skill prefer?**

The preferred terms list in the Marketing plugin's brand-review skill chooses "email" with no hyphen over "e-mail". For data, it prefers the singular "data is" over "data are", with one exception: the plural applies when the publication requires it. The list also prefers "website" as one word over "web site".

These entries belong to the skill's terminology management guidance, which recommends maintaining a list that pairs each preferred term with its incorrect alternative.